**Architecture decision record: context handling for two warehouse assistants**

**Context.** We operate two Claude applications. The first is an inventory reconciliation job on the Messages API that makes a long series of tool calls. The second is a staff helper built on Managed Agents. Both can accumulate more history than a context window holds.

**Options considered.** Compaction replaces older context with a summary and so extends the effective context length. Its threshold form, currently in beta, runs automatically at a token threshold. It suits task-oriented prompts whose follow-up work, often tool use, might exceed the context window, and also multi-turn chats that users keep open for a long time. The reconciliation job is the first kind and the staff helper is the second.

**Decision.** The two products need different treatment.

- The staff helper needs no change. Managed Agents always compacts the session's conversation history to fit the context window.
- The reconciliation job must opt in, because the Messages API compacts at a threshold only when the request includes a `compact_20260112` edit in `context_management.edits`, sent with the beta header `compact-2026-01-12`.

**Model check.** The job runs on `claude-haiku-5-5`, which supports threshold compaction, as does `claude-haiku-4-5-20251001`. We are also evaluating Fable and Mythos models for it. The supported ones are `claude-fable-5`, `claude-fable-5-1` and `claude-fable-5-2`, and `claude-mythos-preview`, `claude-mythos-5`, `claude-mythos-5-1` and `claude-mythos-5-2`.

**Consequences.** The job's request code gains the edit and the header, and it must append each full response to its messages so the summary carries forward.